**`response1.container.id` as input to a second request**

`response1.container.id` is the ID of the code execution container that a first Agent Skills request created on the Claude Messages API. Placing it under `id` in the next request's `container` object, next to the `skills` list, makes that request reuse the container. The code execution tool is listed in `tools` again. In the Anthropic Python SDK, with `messages` holding the conversation so far:

```python
response2 = client.messages.create(
    model="claude-opus-5-6",
    max_tokens=4096,
    container={
        "id": response1.container.id,
        "skills": [{"type": "anthropic", "skill_id": "xlsx", "version": "latest"}],
    },
    messages=messages,
    tools=[{"type": "code_execution_20250825", "name": "code_execution"}],
)
```